Releases at an online bookshop go out at midday, and the developer behind its recommendation agent has wrapped the server process in a shell script that sleeps before passing along the stop signal. The aim is to give traffic time to move elsewhere.

A self-hosted Claude Managed Agents server can do this itself with `server.shutdown_delay`. After a stop signal, the server keeps serving for that long, and during the delay its readiness probe, the check that reports whether it should receive traffic, answers `not_ready`. The default is `0s`, and the longest allowed value is `5m`. A duration is a number with a unit:

```yaml
server:
  shutdown_delay: 30s
```

The environment variable `CMA_SERVER__SHUTDOWN_DELAY` sets the same value and takes precedence over the file.